Claude Mythos Preview takes a `budget_tokens` reasoning budget through the Messages API on the Claude API, where extended thinking has available status for it. No offering of Amazon Bedrock, Claude Platform on AWS, Google Cloud or Microsoft Foundry lists the model for this feature. With the Python SDK, a request looks like this:

```python
client = anthropic.Anthropic()

response = client.messages.create(
    model="claude-mythos-preview",
    max_tokens=16000,
    thinking={"type": "enabled", "budget_tokens": 10000},
    messages=[{"role": "user", "content": "Is 1,001 prime?"}],
)
```

The budget has to be 1,024 tokens or more and stay below `max_tokens`.